**Message threads and `passthrough` user profile IDs**

A message thread on the Claude API is sensitive to changes in the user profile ID, the `uprof_` value that attributes requests to an end customer. If a conversation switches between a `passthrough` ID (from a profile whose `access_type` is `passthrough`) and another ID or no ID, a request to continue the thread returns a `404` error. The thread helper in Anthropic's SDK responds by replaying the conversation in a new thread.